**Editing an agent file, and what `refusing to apply` means**

A support lead has changed the agent file under `agents/` in one of the self-hosted sandbox demos in anthropics/claude-quickstarts. He worries that applying again will leave him with a duplicate agent.

It will not. Running the command again from the demo's directory after a file edit updates the same resources in place, as a new agent version:

```sh
ant apply --yes .
```

Suppose the command instead prints `refusing to apply`. That message means a resource was changed or archived in the Console, perhaps by a teammate. `ant apply` prints the reason, and a `--force` flag exists. The repository's `CLAUDE.md` runbook tells Claude to show the user the printed reason before reaching for `--force`, so he should expect to see that explanation first.